Shirin, a tour guide, wants Claude on her Android phone to find a hardware store near today's stop. It's a one-time errand, and she wonders whether saying no to a prompt would break the rest of the app.

Claude for Android requests permissions only when a specific feature needs them. For features such as location or calendar access, it asks contextually, meaning at the point in the conversation where the need arises, and explains why the access is needed. The prompt offers three options: Allow once, Always allow, or Don't allow. Allow once suits Shirin's single search.

If she picks Don't allow, she can still use other capabilities, such as drafting a message to her group or setting an alarm. One limit applies: members of Team or Enterprise plans can't access the location tool at this time.